**Do I need a regex to strip triple backticks off Claude's batch moderation output before parsing it?**

Anthropic's Python batch moderation example for the Claude API has no such step. It handles the matter in the prompt, with two instructions: "Respond with ONLY a JSON object" placed before the format description, and "Do not include markdown formatting or code fences in your response" in the closing notes. The reply's text then goes straight to the parser:

```python
text_block = next(block for block in response.content if block.type == "text")
assessment = json.loads(text_block.text)
```

Here `response` is the result of `client.messages.create`. Since `json.loads` receives the text unmodified, keep both instructions when you adapt the prompt.